Ingrid, an embedded-systems engineer, runs a pared-down Linux desktop with no keyring software installed. After she types her API key into the app's settings, a note appears beneath it, and she wonders whether saving went wrong.

The key was saved. Claude Desktop on third-party (3P), from version 4.4212.0, encrypts API keys saved in the in-app configuration window with the operating system's secure storage, where the app can use it. On Linux that means GNOME Keyring or KWallet. On devices with no secure storage that the app can use, such as Linux with neither of those, the key stays unencrypted, and the configuration window shows **This key is saved unencrypted on this computer.** under the key.

On Ingrid's machine, the key sits unencrypted in the `configLibrary/` files in the application-data directory, and the message reports that state.